**Q: Files copied, token stored. How do I launch the added Docker Compose host and prove that it, specifically, is serving our Claude Enterprise MCP tunnel?**

Start the stack from the deployment directory:

```bash
docker compose up -d
```

Check the connection next, and then test the tunnel with a tool call. One good response proves little, because any connected tunnel client can receive a request and another install may have answered it. Keep making tool calls while you watch the `mcp-proxy` log on the new host. You're finished when that host's log shows `request completed` with status `200` or `202`.